A developer building a cooking assistant streams Claude's replies and lets the server hold the conversation so each turn sends only new messages. To save time, her code fires off the next request the moment it sees the reply's ID, and now some of those requests fail with a 404.

She is using message threads, a beta feature of the Claude Messages API (beta header `message-threads-2026-08-12` on every request), where a continue request points at the previous response through `previous_message_id`. On a stream, the response `id` shows up early, in the `message_start` event, but it is not yet safe to continue from. A continue request sent before the stream finishes can return a 404. The fix is to record the `id` at `message_start` and hold the next continue request until `message_stop` has arrived.